**A sales call asks about three clouds**

A startup makes demand-planning software for florists and is pitching to three wholesale chains. One runs on AWS, one on Google Cloud, and one on Microsoft. The product's best feature has Claude reason through seasonal orders before recommending quantities, and the founder needs to know whether all three buyers can have it.

That feature rests on thinking, the work Claude does before answering. Beyond the Claude API, thinking is stable on these platforms:

- Amazon Bedrock
- Amazon Bedrock (bedrock-runtime)
- Claude Platform on AWS
- Claude Models on Google Cloud (Anthropic managed)
- Claude Models on Google Cloud (Google managed)
- Microsoft Foundry

All three buyers are covered. The AWS customer has three listed routes, the Google Cloud customer has two, and the Microsoft customer has Microsoft Foundry. The founder still has to pick a Claude model that supports thinking.